**Design note: how Claude Code evaluates and loads plugin relevance**

Plugin relevance lets a marketplace operator attach signals to a plugin entry in `marketplace.json`, so that Claude Code suggests the plugin when a session matches. Three parts of its behavior affect how operators write those entries.

*Where matching runs.* Claude Code tests signals on the user's own machine, without extra network traffic. Neither Anthropic nor the marketplace operator is told which signals matched or what their values were.

*What the file signals see.* Two signals are described in terms of reading: `filesRead`, which matches file paths against glob patterns, and `manifestDeps`, which matches dependencies in package manifests. Their reach is wider than reads alone. Both also match files that Claude has written or edited during the session, along with the project's auto-loaded `CLAUDE.md` memory files. A pattern like `**/*.tf` can therefore match when Claude creates a new Terraform file.

*How loading treats unexpected values.* Unknown fields and oversized fields are handled in opposite ways. A field under `relevance` or `relevance.signals` that the client doesn't recognize is ignored at load time, which lets older clients keep loading a marketplace that uses fields unfamiliar to them. A field the client does recognize is held to its limit. If its value exceeds that limit, the entire plugin entry becomes invalid, and users can't install that plugin from the marketplace until the operator fixes the value. An oversized value thus costs more than the suggestion. Operators can catch the problem before publishing with `claude plugin validate`, which reports the same limits.